Isotype controls in CITE-seq data should have low counts, so their means are inspected before totalVI is trained. A loop over the stored protein names finds them by matching "isotype" or "control".

```python
protein_counts = adata.obsm["protein_expression"]
protein_names = adata.uns["protein_names"]
for i, name in enumerate(protein_names):
    if 'isotype' in name.lower() or 'control' in name.lower():
        print(f"{name}: mean={protein_counts[:, i].mean():.1f}")
```

Together with a look at the smallest and largest per-cell protein totals, this loop forms the Protein QC step of `citeseq_totalvi.md`, a reference in the scvi-tools skill of Anthropic's Bio-Research plugin.